**How to keep an idle self-hosted Claude Code session while its processes finish**

In Claude Code self-hosted environments (public beta, Team and Enterprise plans), a runner started with `--release-idle-session-min` releases idle sessions. The `--hold-idle-file` flag delays that release until processes a session left on the host, such as `nohup` jobs, finish. It requires Claude Code v2.1.311 or later. These steps assume a non-root runner on a host. If yours runs as `root`, move it to a dedicated user first, because its sessions could touch the file themselves.

1. Create a local directory such as `/var/lib/claude-hold` with mode `755`, owned by a user other than the runner's, such as `root`. The runner and its sessions share one OS user. Check that this user can't write to the directory or its parents.

2. Start the runner, pointing `--hold-idle-file` at a regular file in that directory. Replace `<writable-dir>` with your base directory. This releases idle sessions after 30 minutes and held sessions at most 4 hours after they went idle. Keep `--max-hold-min` above `--release-idle-session-min`, or nothing is held.

```bash
claude self-hosted-runner \
  --environment-secret-file /etc/claude/environment-secret \
  --base-dir '<writable-dir>' \
  --release-idle-session-min 30 \
  --hold-idle-file /var/lib/claude-hold/hold-idle \
  --max-hold-min 240
```

3. As the directory's owner, `touch` the file from the host more often than every three minutes while the processes run. The first `touch` creates it. In `root`'s crontab:

```text
* * * * * pgrep -x nightly-build > /dev/null && touch /var/lib/claude-hold/hold-idle
```

Replace the `pgrep` check with your own way of finding leftover processes. It must stop matching when they finish, or every idle session on that runner stays held until the cap.

4. When a session's idle time runs out, look for `idle release held` in the runner's log. If it is missing, read `leftover-hold=` in the `watchdog config` startup line for the file and cap, or the reason nothing is held.